**Q: Every time Claude Desktop ships a new managed setting, do I have to upgrade our Claude apps gateway before I can put it in a policy?**

Usually not, provided the gateway is recent enough. On a gateway server running Claude Code v2.1.295 or later, most keys from a newer Claude Desktop release can go in a policy's `desktop` block in `gateway.yaml` with no gateway upgrade. New sub-keys inside a key the gateway already knows have a higher threshold: most of those need no upgrade once the gateway runs v2.1.321 or later.

The word "most" matters. A new choice in a known key's fixed list of values still fails at boot, and so does a name that looks like a typo of a key you can set. Test the policy before deploying to find out.